How can you tell that a Google Cloud workload's token exchange for the Claude API went through? Look at what `POST /v1/oauth/token`, the Workload Identity Federation exchange endpoint, sent back. Success brings two values: a lifetime measured in seconds and a short-lived credential for Claude API calls. The lifetime arrives in the `expires_in` field. The credential arrives in the `access_token` field, and its first characters are `sk-ant-oat01-`.